Allium's connector for Claude offers ready-made metrics in four areas: stablecoins, DEXes (decentralized exchanges), lending, and RWAs (real-world assets). Its Claude marketplace listing presents pulling these metrics as an alternative to running SQL, so a user analyzing blockchain data in Claude can either query across chains or pull a prepared metric for one of those areas.